**How to prepare a connection with the build-connector skill**

These steps cover what the build-connector skill in Anthropic's Small Business plugin directs Claude to settle before it creates a connector, the link that lets Claude reach a business owner's software.

1. **Shrink the request to one job.** A request such as "connect my ERP" has no definition of done. The skill warns that it turns into a project, stalls, and leaves the owner concluding that the whole capability doesn't work. Claude is to ask what the owner would do with the connection first and then begin with one endpoint that unblocks one thing.

2. **Look for something that already exists.** The search order is fixed: the Claude connector directory and MCP registry come first, Zapier second, and scheduled exports third. An hour spent building what already existed is, in the skill's words, "an hour the owner paid for nothing." Claude reports what it found before building, and what it builds is the Zapier connection. Hand-written code against the tool's REST API is ruled out.

3. **Ask about the subscription plan.** API access is frequently gated to higher tiers. The outcome to avoid is reading the docs, building the connector, and finding at test time that the token endpoint returns 403.

4. **Request the minimum access.** Asking for full access is simpler than working out the minimum, and the skill treats that shortcut as a mistake, because a connector with write access to the system of record can cause damage the owner has no way to reverse or even notice. The narrow scope is stated in plain terms before anything is created, as in the skill's example:

```
Read-only is enough for this — it only needs to see work orders. If you later
want it creating them, that's a separate change and I'd add approval gates.
```